**Q: I want several lines in my Claude Code mod's pane, each styled differently and one under another. How do I stack them?**

Nest them in a `Box`, the element that arranges other elements, and set `flexDirection: 'column'`. Each `Text` in the `children` array gets its own line:

```javascript
Box({
  flexDirection: 'column',
  children: [
    Text({ children: ['Plain text'] }),
    Text({ bold: true, children: ['bold'] }),
  ],
})
```

This draws `Plain text` on the first line and a bold `bold` on the second. To add more lines, add more elements to the array; nine `Text` elements give a pane with nine lines. Return the `Box` from your mod's `ui.render` handler, where `$.ui.resolve(e)` provides both `Box` and `Text`.